**Lost recording versus lost access in the Claude Compliance API**

An organization that disables the Claude Compliance API can lose one of two different things. It can lose *recording*, meaning that data is never captured, or it can lose *access*, meaning that keys are temporarily unable to read something. The distinction determines what comes back when the Compliance API is enabled again.

**Lost recording is permanent.** Activity and transcripts that go uncaptured while the Compliance API is off cannot be recovered afterward, and enabling it again does not change that. Two kinds of data belong here. The first is new activity in the Activity Feed, the stream of organization-wide activity events. The second, for Claude Enterprise organizations, is the content of local session transcripts, which is captured only while the Compliance API is on.

**Lost access ends when the Compliance API returns.** Access Transparency events are the clearest case. For an organization enrolled in Access Transparency, these events continue to be recorded throughout the off period, although nobody in the organization can read them. The Activity Feed serves them once the Compliance API is on again. Plugins, connectors, and connector requests follow a comparable pattern in the Admin API: `read:compliance_org_data` stops granting reads of them and later grants those reads again.

**History recorded earlier is left in place.** Disabling the Compliance API halts new Activity Feed recording, but it deletes none of the events that the feed already held. It is therefore not a way to erase past activity events.